A game developer often starts a long task in Claude Code and switches to her level editor. She would like a bell or a desktop notification when her attention is needed. She plans to use a hook, a command that Claude Code runs on an event, but her hook script has no controlling terminal to write to.

Claude Code 2.1.141 added a field for this case. A hook's JSON output can include `terminalSequence`, which lets the hook emit desktop notifications, window titles and bells without a controlling terminal.

Her script therefore does not need direct access to the terminal. It returns JSON as its output and places the notification, title or bell sequence in the `terminalSequence` field. She needs version 2.1.141 or later, since that release introduced the field.